**A build tool that the hosted container doesn't include**

Suppose a Claude Managed Agents job relies on an in-house binary installed only on the team's servers. The cloud container lacks it, which is one of three reasons to move tool execution off the `cloud` environment that simple jobs normally use. The other two are secrets that can't leave the developer's infrastructure and tools that have to run there. Any of these points to a `self_hosted` environment.